**Choosing the machine for a lost-reasoning diagnosis**

Which computer should process recorded conversations when a Claude API app loses earlier reasoning on Claude Fable 5.2 or another preserved-thinking model? Pick one that may hold the end users' data, since the recordings contain their conversations unaltered. That condition applies to both tools that read the recordings, the replay probe `drop_block_probe.py` and the request differ `prefix_diff.py`. Repackaging the material does not loosen anything: if those conversations get turned into an eval set, it stays out of commits just as the raw captures do.